**Four routes for giving Claude Code extra tools, prompts, or resources**

Running `claude mcp add`, writing an entry in `.mcp.json`, installing a plugin that bundles a server, and adding a connector to a claude.ai account can all lead to the same result in Claude Code. Each one adds a program that supplies Claude with tools, prompts, or resources over the Model Context Protocol. That kind of program is called an MCP server.